**Reading Microsoft Teams through the local connector**

Searching Teams messages from Claude Desktop's local Microsoft 365 connector takes two scopes, `Chat.Read` and `ChannelMessage.Read.All`, even for 1:1 and group chats; the tool is `chat_message_search`, which also covers channels. The same `ChannelMessage.Read.All` scope lets Claude list a channel's messages or one conversation's replies with `teams_list_channel_messages`. Browsing teams and a team's channels requires `Team.ReadBasic.All` and `Channel.ReadBasic.All`, used by `teams_list_teams` and `teams_list_channels`. To pick out a chat to read or post in, Claude lists chats and their members with `teams_list_chats`.